The staff directory at an interior-fittings wholesaler is a PHP application, and its maintainer wants each profile to show a small "earned on" date beside any Claude course badge. Today people type those dates in themselves.

The date is available from the Admin API. Each Claude Academy enrollment, meaning one member's record in one course, has a `badge_issued_at` field that tells whether the member got the course's badge and when, for example `"badge_issued_at": "2026-10-08T18:04:10Z"`. In the PHP SDK, the directory reads it as `badgeIssuedAt`. Other SDKs spell it differently: `BadgeIssuedAt` in C# and Go, and `badgeIssuedAt()` in Java.

The field answers questions about badges only. Completion is checked through `status.type`, since some courses have no badge and a badge can be deleted or revoked. The enrollments endpoint requires a Claude Enterprise organization without HIPAA readiness enabled.